**Keeping a quiet SSE stream open in a local Claude Code channel**

A server-sent events (SSE) stream that shows Claude's replies may go silent between messages, and it should stay connected while it waits. The sample Claude Code channel `webhook.ts`, written in TypeScript for Bun, handles this by setting the idle timeout to zero. Its listener is bound to `127.0.0.1` on port `8788`. All three values are options of `Bun.serve`. A channel is an MCP server feeding events to a session; the feature is in research preview and off for Team and Enterprise organizations until they enable it.

```ts
port: 8788,
hostname: '127.0.0.1',
idleTimeout: 0,
```